The quickdesign skill's MCP reference gives two remedies for a QuickDesign connection to claude.ai that fails mid-flow. The first is to try once in an Incognito or private window, because browser extensions sometimes block third-party cookies. The second is to clear claude.ai's connector entry and re-add it, because a stale token from a half-finished setup can stick around.